**Stripping the suffix is not enough for a Foundry fallback**

Taking the refused fast mode model and removing `-fast` from its name still points at the same model, so it doesn't make a suitable Claude fallback on Microsoft Foundry. A fallback is the second model that receives a refused request, and it should be a deployment of another model. Because Foundry gives fast mode separate model IDs, that other deployment should also come without `-fast`. Apply this to every fallback, whether the SDK's client-side fallback or your own code performs the retry.